**On-demand compaction on Amazon Bedrock (bedrock-runtime)**

On-demand compaction summarizes a Claude conversation when an application sends the `compaction` parameter. On Amazon Bedrock (bedrock-runtime) it is in beta and available through the InvokeModel API, with the `compact-2026-09-04` beta sent in the request body. Supported models are Claude Fable 5.2, Claude Mythos 5.2, Claude Fable 5.1, Claude Mythos 5.1, Claude Fable 5, Claude Opus 5.6, Claude Opus 5.5, Claude Opus 5, Claude Opus 4.8, Claude Opus 4.7, Claude Opus 4.6, Claude Sonnet 5.6, Claude Sonnet 5.5, Claude Sonnet 5, Claude Sonnet 4.6, and Claude Haiku 5.5.